**I put a 60-second sleep after sending my message so the agent has time to finish. It feels hacky. What should I do instead?**

Drop the sleep and read the event stream. A Claude Managed Agents session (the feature is in beta) delivers real-time updates while the agent works, and the agent emits `session.status_idle` once it has nothing more to do. In Python, open the stream, send your user event inside it, and leave the loop on that event:

```python
with client.beta.sessions.events.stream(session.id) as stream:
    # send the user.message event here, after the stream opens
    for event in stream:
        match event.type:
            case "agent.tool_use":
                print(f"\n[Using tool: {event.name}]")
            case "session.status_idle":
                break
```

Along the way, `agent.tool_use` events name the tools being used and `agent.message` events carry the agent's text.